Sending an email, saving or sending a draft, batch deleting emails and restoring a thread from the TRASH folder are all Zoom Mail API operations tied to the same pair of permissions. So are updating or deleting a single email, draft or thread, batch modifying emails, and moving items to TRASH. The Zoom plugin in anthropics/knowledge-work-plugins lists identical APIs under both classic OAuth scopes: `mail:write`, for the user's own mailbox, and `mail:write:admin`, for all mailboxes under the account.